A weather-balloon hobby group logs flights with a Rust program and wants Claude to narrate each launch from the telemetry. A member added the Anthropic crate with a bare `cargo add`, then went looking for a separate Google crate from Anthropic to go with it.

In Rust, support for Claude Models on Google Cloud (Google managed) is a feature of the `anthropic` crate itself. Turning on the `vertex` feature provides `vertex::Client`, the client for this offering. The install also adds `tokio` with two features, `macros` and `rt-multi-thread`:

```bash
cargo add anthropic --features vertex
cargo add tokio --features macros,rt-multi-thread
```

With those in place, the program calls Claude through `vertex::Client`, which authenticates with Application Default Credentials. The group also needs a Google Cloud project that can use Agent Platform and an IAM role that includes `aiplatform.endpoints.predict`.